**Finding the page for GitHub in Claude**

Someone who wants to connect a GitHub account to Claude and someone who already connected one both go to the same address to manage the link: https://claude.ai/customize/connectors/integration-github. That URL is the dedicated page of the GitHub integration, a feature built into Claude. If the page doesn't open for a member of a Team or Enterprise organization, a person who manages the organization's settings may need to turn GitHub on.